"Why did reviewing my 400-line seating chart module cost so much?" asks the author of a wedding planner app. Her agent cut the file into twenty-line slices and gave each slice to a separate helper.

The fix is granularity guidance in the tool description. In Anthropic's orchestration mode example for the Claude API (Python, `claude-opus-5-6`), the `Workflow` tool, which runs subtasks as parallel agents, includes this instruction:

```python
"Granularity: scope each subtask to a distinct concern, component, or question rather "
"than per line or per file section. ..."
```

For her module, suitable subtasks would be table capacity logic, guest conflict rules and input handling. The description also ties the count to the request: a focused review of a module of a few hundred lines rarely needs more than about ten subtasks, while a broad audit of a large codebase can justify more. Each subtask is its own conversation and adds token usage.